**Is the fallback beta header only needed on the first turn?**

*My chat app sends `server-side-fallback-2026-07-01` on the opening Claude API call and leaves it off later turns. I figured once was enough to enable the feature. Right?*

No, send it with each request in the conversation. Server-side fallback is the beta feature that retries a refused request on another model, and it can leave a `fallback` block in your message history. When a later request includes that block but lacks the `server-side-fallback` beta, the API rejects it with a 400 `invalid_request_error` saying that input tag `'fallback'` doesn't match the expected tags. Keeping `server-side-fallback-2026-07-01` on every turn prevents that error.